# Troubleshooting: finding the right Claude Agent SDK example

These entries cover common mix-ups when looking for example code for the Claude Agent SDK, Anthropic's SDK for building agents.

## "I searched the demo repository for the Python recipes and found none."

The two kinds of material are kept apart. The `claude-agent-sdk-demos` repository on GitHub, under the `anthropics` organization, holds complete applications that can be run. Guided Python recipes for the Agent SDK are in the Claude Cookbook. Look in the Cookbook for recipes and in the repository for applications.

## "I want the smallest project I can clone, but I can't tell which one it is."

The project to clone is Hello World. It sits in the `hello-world` directory of `claude-agent-sdk-demos` and is meant for developers who want to start from repo code.

```bash
git clone https://github.com/anthropics/claude-agent-sdk-demos
cd claude-agent-sdk-demos/hello-world
```

## "I cloned Hello World expecting Python."

Hello World is a minimal TypeScript project. For guided Python material, the Claude Cookbook is the place to go, and the Agent SDK quickstart also offers a Python path.

## "I need to build a merchant agent and don't know which example to begin with."

Commerce agents have their own starting point. For a merchant agent or a shopping agent built with the Python Agent SDK, begin from the Claude for commerce reference implementation. It is a complete project that you fork and build on.